A platform engineer at a travel startup builds on Claude Platform. She wants a record of who created API keys and who changed a workspace, and her manager hopes the same record will show the prompts their application sent.

The Claude Compliance API meets the first request and not the second. For Claude Platform it provides activity feed events of two kinds. Admin and system events include member and workspace changes, API key creation and account settings. Resource events include file creation, downloads and skill changes.

Conversation content, meaning prompts and model responses, is not available through the Compliance API for Claude Platform, so her manager will not find the application's prompts there. Conversation content such as chats, uploaded files and projects is part of the Claude Enterprise data. To set up an integration for Claude Platform, she contacts her Anthropic sales team.